To separate "usage grew too fast" from "usage passed a rate limit" in a 429 from the Claude Messages API, look past the error type, since both cases report `rate_limit_error`. This Python function inspects the error body after it has been parsed into a dictionary:

```python
def grew_too_fast(body):
    details = body.get("error", {}).get("details") or {}
    return details.get("error_code") == "ramp_limit_exceeded"
```

A result of `True` means that `error.details.error_code` is `ramp_limit_exceeded`, the code for a ramp limit, which caps how fast an organization's token usage on a model can grow.